By row 200 of his invoice sheet, Dmitri, an independent electrician, can no longer see the column titles, so he keeps a sticky note on his monitor reminding him which column is which. Finding one customer's jobs means reading every line.

If he uploads the sheet to Claude and asks for it to be organized, he gets back more than tidier rows. Claude adds spreadsheet features that make the file functional and easy to use. Frozen headers keep the column titles in view while he scrolls. Clickable filters on each column let him narrow the list to a single customer. Trend charts show how his income moves over time, and formatting makes the numbers easier to read. He needs to download and open the file to use these, since the chat preview shows only the basic data structure.